**Attaching child-process spans to Claude Code's trace**

Spans produced by processes that Claude Code launches through its Bash tool need a parent in Claude Code's trace tree. The changelog for versions 2.1.97 and 2.1.98 describes how they get one: if OTEL tracing is enabled, each Bash tool subprocess receives a W3C environment variable named `TRACEPARENT`.